**Counting who can use a member's personal plugin**

*Terse one: Claude Enterprise, member-owned plugin. Can I expand the shares list into names and call that the access list?*

Call it the list of intended recipients. The owner can share the plugin in claude.ai in three ways: with every member, with a group, or with named members. `GET /v1/organizations/plugins/{plugin_id}/shares` in the Plugins API returns those shares, but it ignores one condition. If your organization has switched off a kind of sharing in its claude.ai settings, shares of that kind stay in the list and give nobody access for as long as the setting is off. Nothing in the list flags this, so check the organization's sharing settings in claude.ai before you report a number.